Two documents land on a contracts manager's desk at an engineering firm. One is headed "Confidentiality Agreement" and stands alone; the other is headed "Consulting Agreement". Leila wants to know which kind of review each will get.

The routing table in the `/commercial-legal:review` skill, part of Anthropic's Commercial Counsel plugin, settles both. A title containing Non-Disclosure, NDA or Confidentiality Agreement is sent to the nda-review skill, on the condition that it is the main agreement. Leila's first document meets that condition. A title containing Master Services Agreement, Professional Services, Statement of Work or Consulting Agreement is sent to vendor-agreement-review, so her second document goes there. Had the confidentiality document been only an attachment to a larger contract, the nda-review row would not have matched it, because that row covers main agreements only.